# Building notification text from a plugin scan (JavaScript)

Suppose a team wants a one-line chat message whenever a plugin version stored through the Claude Platform Plugins API has scan trouble. The wording depends on two fields of the `content_scan` object, and `status` has to be read first, because `reason` changes meaning with it.

```javascript
function describeErroredScan(scan) {
  if (scan.status !== "errored") return null;
  if (scan.reason === null) {
    return "A compliance configuration prevented the scan.";
  }
  switch (scan.reason.replaceAll("-", "_")) {
    case "scan_invalid_archive":
      return "Archive refused or not processed. Fix the archive.";
    case "scan_did_not_finish":
      return "No finished result. Get a new scan.";
    case "scan_unavailable":
      return "Check the unavailable result first.";
    default:
      return "Unrecognized reason. Review manually.";
  }
}
```

The first line keeps the two meanings apart. For `errored`, there is no `assessment` and `reason` says why the scan errored. For `completed` with `fail`, `reason` is the main concern found in the files, and that case needs its own message: change the files and store a new version, or accept the concern by allowing the failed scan in claude.ai. A `completed` scan with `unknown` should tell the reader to store a new version.

The branches cover all four errored values: three strings and `null`. The `replaceAll` call handles requests that send the `ce-plugins-2026-09-01` beta, which return those strings with hyphens where the underscores would be.

The `null` message deserves a longer follow-up. A configuration such as zero data retention or customer-managed encryption keys stops any new scan from running while it is in place. The step then is to store a new version, which is not scanned, so its whole `content_scan` field is `null`. Callers must test for that before passing the object to this function. Once the configuration is gone, get a new scan.